Hannah attaches her garden-design studio's memory store to an agent session and assumes the agent can only consult it. Before going further, she wants to verify the mode in which the store was attached.

The session object from the beta Create Session endpoint for Claude Managed Agents on Amazon Bedrock (`POST /anthropic/v1/sessions`) lists it in `resources` as an entry with `type: "memory_store"`. Its `access` field is `read_write` or `read_only`, and it is `read_write` if the request didn't set it. Hannah set nothing, so her assumption was wrong.

The entry has two identifiers. `id`, starting with `sesrsc_`, identifies the session resource, while `memory_store_id` (`memstore_...`) identifies the attached store. `instructions` carries per-attachment guidance on how the agent should use the store, or null if unset. Session resources cannot be changed after creation, so attaching it read-only requires a new session.